Anthropic's 2026 Agentic Coding Trends Report predicts under Trend 6 that timeline compression will change project viability. Timeline compression here means that development work that once took weeks takes days. The report names two results of this shortening: projects that were previously unviable become feasible, and organizations can respond to market opportunities more quickly than before.